For Claude to tell a user "the weather service is unavailable, please try again later," or to retry the lookup, it first has to learn that the lookup failed and why. When a client tool in your Claude API application throws, catch the error and hand its message back instead of a normal result. The message belongs in the `content` of the `tool_result` block, next to `"is_error": true`.

```json
{
  "role": "user",
  "content": [
    {
      "type": "tool_result",
      "tool_use_id": "toolu_01A09q90qw90lq917835lq9",
      "content": "ConnectionError: the weather service API is not available (HTTP 500)",
      "is_error": true
    }
  ]
}
```